**Q: I've set up a few MCP servers before. My understanding is that Tomba's comes with resources and prompts, and isn't just a bundle of tools. Correct? And what jobs is it aimed at?**

Correct. The Claude marketplace listing for the Tomba MCP Server says it offers "a variety of tools, resources, and prompts," so all three are part of the plugin. Their stated purpose is to help users apply Tomba's capabilities to three jobs: lead generation, email verification, and contact enrichment. The server reaches those capabilities by integrating with the Tomba.io API. Of the three kinds of offering, the tools are the ones that the marketplace listing names individually. There are eleven, among them `domain_search`, `email_verifier` and `email_enrichment`.